# Troubleshooting: Reveal Tunnel Token Results (Claude API Tunnels API)

These entries cover `POST /v1/tunnels/{tunnel_id}/reveal_token` in the Claude API's Tunnels API. The API is in research preview, needs the `anthropic-beta: mcp-tunnels-2026-06-22` header and may change without a deprecation period. The endpoint answers with a `BetaTunnelToken` object whose three fields are `type` (always `"tunnel_token"`), `id` and `tunnel_token`, the last being the connector token that runs the tunnel.

**"I called the endpoint again to get a new token, but the string is identical."**
That is the expected result. Repeated calls give back one and the same connector token until the token is rotated, meaning replaced with a new value. Revealing does not issue a different token.

**"The value is the same each time, so is Anthropic keeping a stored copy?"**
No. Anthropic does not store the token; the value is fetched live on every call. It repeats because the tunnel's current token is unchanged.

**"The token that I revealed today differs from the one that I saved earlier."**
Compare the `id` fields of the two responses. The `id` is a stable identifier for the current token value, and rotation changes it. A different `id` for the same tunnel points to a rotation between the two calls, and the newer response holds the current token.

**"I read `id` from the response and used it as the token."**
The wrong field was picked. The `id` identifies a token value, while `tunnel_token` carries the connector token, which is a credential.